An administrator comparing Claude Desktop usage with a provider bill in a third-party (Desktop 3P) deployment needs cached tokens, because the provider charges for them and the on-page token totals omit them. A CSV download has those figures: for every member matching the current search of the **Team** table, it lists input, output, and cached tokens along with any estimated cost. The file comes from clicking **Export** on the **Desktop usage** page.